Delete project in the Compliance API (Claude Enterprise only) has a specific limit for projects in the new projects experience that were upgraded from a classic project. Sessions created before the upgrade can remain once the project is deleted. Up to the moment of the delete, the API lists these pre-upgrade sessions under the new project, so their presence in that project's session list does not mean that the call will remove them.